Each new sign-up for Devon's online language school has started to cost more in ad spend than it did last month, and his sales team says the people filling in the form are less serious. He has exported his Facebook campaign data and needs to know where to look first.

The `facebook-ads-account-audit` skill fits this problem. It belongs to Facebook Ads Optimizer - Automations.app, a plugin in the Claude marketplace. Its listing says the skill audits Meta/Facebook Ads Manager exports for three things: performance changes, funnel problems and priorities. The listing recommends it for diagnosing rising CPA (cost per acquisition), lower ROAS (return on ad spend), or weaker lead quality.

Devon has two of those three symptoms, rising CPA and weaker lead quality. Because the skill works on Ads Manager exports, the file he already downloaded is the material for the audit.